Two agents at a car-rental company operate a booking screen the way a clerk would. One runs on Claude Opus 4.8. The other runs on Claude Opus 5.5 through Amazon Bedrock. The lead developer assumes that the newer one needs no work to reach Claude Opus 5.6.

Both rely on computer use, and both Messages API integrations have a step to take.

The Claude Opus 4.8 agent must move computer use to the toolset and update its agent loop, the code that runs Claude's tool calls and returns the results. The same goes for code leaving Claude Opus 5, 4.7, 4.6, 4.5, 4.1, or Claude Sonnet 5.

The Bedrock agent must replace the `computer_20251124` tool with the toolset. This step is for code on Amazon Bedrock that comes from Claude Opus 5.5 or Claude Sonnet 5.5.